Anyone expecting a day-by-day breakdown from Claude Platform's beta Usage and Cost Analytics API may be surprised to receive a single row for each model and workspace pair. That is the normal outcome of this query:

```
GET /v1/organizations/analytics/cost?starting_at=...&group_by[]=model&group_by[]=workspace_id
```

Results come as rows, and each combination of grouped values spans the full range unless you ask for time slices. Slicing by minute, hour or day is opt-in: add `ending_at`, which becomes mandatory, and set `time_bucket_width` to `1m`, `1h` or `1d`.